A woman who runs a small online pottery shop wants to know whether her pages are climbing in search results, whether visitors are arriving, and whether search engines have picked up her newest product pages. She already works in Claude most days and would prefer to check these things there.

SEO by Markifact addresses this need. It is a plugin listed in the Claude marketplace, and its listing describes its purpose in one sentence: "Track rankings, traffic and indexing in Claude." Those three items match her three questions. Rankings are where her pages appear in search results, traffic is the visits they receive, and indexing is whether a search engine has recorded a page. The listing for SEO by Markifact is at claude.com/marketplace/plugins/seo-by-markifact, and it says the work is done by Markifact's SEO MCP.